**My connector's row just flipped to Live. What's my next move, and what's my exit if it goes badly?**

**Answer:** Expect a short wait first. Once the **Sign-up with Claude** column in the Claude Console reads **Live**, the **Continue with Claude** dialog box gets to your users within about 2 hours. The moment it shows up, test from your listing by adding the connector there and going through the dialog box.

Your exit runs through Anthropic support: contact them to have the dialog box turned off. That direction carries the same delay of about 2 hours, so people can keep seeing the offer for a while after you ask. This is all part of the Signing in with Claude beta, where behavior can change.